**Q: A coworker says she shared one of her Claude plugins with me, so it should be listed somewhere on the Plugins page, right?**

Right. In Claude, plugins that colleagues have shared with you appear on the Plugins page under the heading "Shared with you". The screenshot in Anthropic's changelog entry "You can now share plugins" shows two plugins listed there, shared by Theo and Mila. Plugin sharing is generally available on Team and Enterprise plans in Claude apps. Your coworker can share a plugin with specific people in your organization when it is one she uploaded or created, and that kind of sharing follows your organization's skill sharing setting.